**Q: Claude Code sometimes wraps up while my tests are still red, which drives me nuts. Can I have something check the unit tests before it's allowed to finish?**

A `Stop` hook with `type: "agent"` does this. It spawns a subagent that verifies the tests before Claude finishes:

```json
{
  "hooks": {
    "Stop": [
      {
        "hooks": [
          {
            "type": "agent",
            "prompt": "Verify that all unit tests pass. Run `npm test` and check the results. $ARGUMENTS",
            "timeout": 120
          }
        ]
      }
    ]
  }
}
```

`$ARGUMENTS` stands for the hook input JSON. The config alone isn't enough: agent hooks run in `dontAsk` mode, where commands needing approval are denied, so add an allow rule such as `Bash(npm test *)` to let it run the tests. Agent hooks are experimental and may change, so prefer command hooks for production workflows.